Revocation ends what a setup token can do from then on, but it doesn't undo a certificate authority (CA) that the token already put on an MCP tunnel in Claude Enterprise. That matters behind a forward proxy that intercepts TLS, which can read any setup token. For each token, collect the CA fingerprints from the tunnel's installs and have an Owner compare them with what the tunnel's page lists. The forward proxy's own CA isn't expected there. The list to check is labeled **Certificates**.